To keep her chat history tidy, an engineer on a warehouse inventory assistant rebuilds each of Claude's replies by hand. She copies over the tool request, drops Claude's reasoning, and sends the trimmed version back with the stock counts.

That trimming is the wrong move on the Claude API when thinking is combined with tools. On Claude Sonnet 5.5 (`claude-sonnet-5-5`), thinking blocks, which hold Claude's reasoning, carry a signature and are bound to the conversation prefix, meaning everything that came before them. The assistant turn therefore has to go back exactly as received. In the Anthropic Python SDK, she appends `response.content` whole:

```python
full_conversation.append({"role": "assistant", "content": response.content})
```

This one line keeps the `thinking`, `redacted_thinking`, `text` and `tool_use` blocks in their original order. Earlier assistant content stays unchanged on every later follow-up request as well, not only the next one.